A new hire's first day starts at 9:00 with welcome and orientation from the manager. IT or the onboarding buddy handles IT setup and a tool walkthrough at 10:00, team introductions come at 11:00, and a welcome lunch with manager and team is at 12:00. The manager returns at 1:30 for the company overview and values, and at 3:00 for role expectations and the 30/60/90 plan. At 4:00 the new hire has free time to explore tools and docs. That is the Day 1 schedule in the template of `/onboarding`, a skill in Anthropic's `human-resources` plugin (GitHub repository anthropics/knowledge-work-plugins).